Two kinds of access to Claude models in AWS GovCloud (US) appeared in Anthropic's announcement of November 30, 2026. One kind required an application and verification, and it applied to Claude Mythos 5.2, which was offered to eligible U.S. public sector security teams. The other was general availability, already in place on that date for Claude Opus 5.5 and Claude Sonnet 5.5.